For a chemistry-homework checker on the Claude API, the team tested only the lowest and highest effort settings and drew a straight line between the two scores to estimate everything in the middle.

The line can mislead. Effort curves differ by Claude model family and are not always monotonic, which means that higher effort does not always score higher on an eval. In one measured case, a family did better at medium than at high. Another measured score curve had a knee that sampling only the endpoints cannot see.

An interpolated middle score is therefore a guess. If the team wants to know how medium performs, it runs medium on the family it plans to ship. It also checks that realized thinking tokens change between levels before crediting a step up, and it avoids reusing a curve measured on a different family.